**Output piles up while Claude is responding**

A crawler tool emits a progress line and then its final summary, both during a request that Claude has not yet answered. The application holds them until the response comes back. In the following message it sends one `tool_result` block for that call, with the two texts on separate lines and the status of the more recent output. It would not merge either text into the initial running result that made the call async. This is the joining rule for late results in async tools on the Claude API.